**What do I have to put in the URL to fetch a spend limit from the Claude API? User ID, period, something else?**

You only need the spend limit's own ID. The Get Spend Limit endpoint in the beta organization API has one path parameter, `spend_limit_id`, a string holding the ID of the spend limit you want:

```
GET /v1/organizations/spend_limits/{spend_limit_id}
```

A user ID or a period does not go in the path. Those details come back in the response instead: a spend limit is a cap on metered spend for one scope and period, and the example response reports them in its `scope` and `period` fields. In a shell, the full URL is `https://api.anthropic.com/v1/organizations/spend_limits/$SPEND_LIMIT_ID`.